No deletion was planned for existing conversations, Anthropic said on November 24, 2026, in a changelog entry about a model leaving the selector on Free, Pro, Max, and Ultra plans. From December 8, 2026, the affected chats would start shifting, as users continued them, to either the user's default model or Claude Sonnet 5.5, although some would not change over by themselves. The chats in question were those on Claude Sonnet 4.6.